The `max_tokens` parameter of a Claude API request can restrict the response to a single token when it is set to 1. The setting goes in the request body:

```json
"max_tokens": 1
```

This usage is given in the evaluation set of the Claude Cookbook guide on retrieval augmented generation, published July 2, 2024, where both the reference answer and the generated answer named the same parameter and value.